Every Monday, an engineering manager at a media company needs a quick read on whether the team's prepaid cloud deals are paying off, provider by provider, and what to deal with first.

The Archera connector for Claude, listed in the Claude marketplace, offers a portfolio health check per cloud. The portfolio is the company's set of cloud commitments, such as Reserved Instances, Savings Plans and Committed Use Discounts, on AWS, Azure and Google Cloud. For each cloud, the check covers five things:

- savings rate
- coverage
- utilization
- expiring commitments
- prioritized next actions

Because Archera's connector works in plain language without a dashboard, the manager can ask Claude something like, "What are our savings rate and utilization on Azure, and what is expiring?" The prioritized next actions address his question about what to handle first.